Every release, Felix updates two versions of the same order-tracking screen for his Model Context Protocol (MCP) server, one adapter per host family, and the screen still behaves a little differently in each. His manager asks why a shared standard would help.

SEP-1865, created 2025-11-21, made that case when it proposed MCP Apps, the optional MCP extension for server-delivered interactive interfaces. It argued that without formal standardization, servers could not reliably expect UI support via MCP, each host might implement slightly different behaviors, and security and auditability patterns were inconsistent. Developers also had to maintain separate implementations or adapters for different hosts, such as MCP-UI versus OpenAI's Apps SDK.

Felix can propose one MCP Apps version of the screen, declared under `ui://`, for clients that negotiate the extension. The current MCP specification, rather than the historical SEP-1865, gives the authoritative requirements.